# Attribution and risk in an html-plan page

The html-plan plugin, kept in the GitHub repository anthropics/claude-plugins-community, produces a plan as one HTML page: a tree of claims, each backed by an exhibit such as a UI mockup, a schema or a slice of code. Two small blocks in its skill carry material that is neither a claim nor an exhibit. One records who wanted the change, and the other warns the reader.

The first is `doc-quote`, which presents the person who asked, in that person's own words. Its attributes include `via` for the channel, `from` for the speaker, `at` for a date and `href` for a link. The skill's blocks reference gives a firm rule for the content: "Quote, do not paraphrase." A long request is shortened with `…`.

Seven values are accepted for `via`: `prompt`, `slack`, `github`, `doc`, `email`, `meeting` and `transcript`. In the reference example, two quotes sit together in a `<details class="thread">` element whose summary starts with "Why":

```html
<details class="thread"><summary>Why · 2 requests</summary>
  <doc-quote via="prompt" from="the user">add send later to the composer… it must never go out early</doc-quote>
  <doc-quote via="github" from="dana" at="2026-03-02" href="https://…">…</doc-quote>
</details>
```

The second block, `doc-note`, speaks in the author's voice. It belongs under an exhibit, where it points out a risk that the reader should weigh. Its form is `<doc-note tone="info|warn|risk|ok|idea"><strong>Risk</strong> One or two sentences.</doc-note>`, so the author chooses one of five tones and keeps the text to a sentence or two.